**Logging refused pages in a price comparison bot**

The team behind a price comparison bot limited which shops its agent may visit and now wants a log of refusals. In Claude Managed Agents (beta header `managed-agents-2026-04-01`), those limits are domain lists (`allowed_domains` or `blocked_domains`) on the built-in web tools, and the two tools react differently to a disallowed site.

`web_search` leaves out any result that its list does not allow. `web_fetch` returns an error result to the agent when the requested URL is disallowed. That refusal shows up in the `agent.tool_result` event, which has `is_error: true` and content naming the error code `url_not_allowed`.

The team's logger can therefore check `agent.tool_result` events for that flag and code to record refused fetches. Filtered search results are absent from what the agent receives.